**"Dependencies install from a lockfile"**

**Dependencies install from a lockfile** is the Claude plugin directory finding for a plugin whose folder root has `package.json` beside `package-lock.json`, `npm-shrinkwrap.json`, `bun.lock`, or `bun.lockb`. The result is a hold for a reviewer, and it applies even when the plugin meets every other check. The directory holds this layout because Claude Code installs the packages in that lockfile at the moment a user installs the plugin.